**Isn't a deleted chat just deleted? Why would the Compliance API care who removed it?**

Because the two routes leave different results. When a user deletes a chat in claude.ai, the Compliance API can still read it: `deleted_at` is filled in and the message content is absent.

A hard delete happens through a Compliance API call or when your organization's retention policy expires the chat. After that, reading the ID returns 404 `not_found_error`:

```text
Chat conversation not found: 'claude_chat_01H5CWunD7RpVJ5bHa8RCkja'
```

Detect user deletions by inspecting `deleted_at` on a successful read. Remember that the same 404 also appears when the chat belongs to an organization your key can't read.